**Taking a personal skill into Cowork, cloud sessions, and project cloud threads**

A skill saved in `~/.claude/skills/` stays on your machine as far as Cowork and Claude Code cloud sessions are concerned, since they don't read that folder. One route covers Cowork sessions, cloud sessions, and a project's cloud threads together, with the caveat that some sessions running in a self-hosted environment skip account skills. That route is to enable the skill for your claude.ai account.